# Code Review Questions for Zoom User Token Handling

A reviewer can use these questions on code that manages tokens for Zoom's User OAuth or Device Flow. The answers reflect the recommendations of the token-lifecycle guide in the OAuth skill of the partner-built Zoom plugin (anthropics/knowledge-work-plugins). In these flows an access token authenticates API requests and a refresh token obtains its replacement.

**Where are the tokens kept?** The guide recommends a database with tokens stored per user.

**Are they encrypted?** Tokens should be encrypted at rest, and AES-256 is the stated minimum.

**What checks the token before a request uses it?** The recommended pattern is an auto-refresh middleware. It fetches the user's `access_token`, `refresh_token` and `token_expiry`, refreshes when little time is left, and hands the valid token to later code:

```javascript
req.zoomToken = access_token;
next();
```

**When does the refresh fire?** It should happen before the access token expires. The example tests for fewer than 5 minutes remaining, expressed in milliseconds:

```javascript
const now = Date.now();
const expiresIn = token_expiry - now;

if (expiresIn < 300000) { // Less than 5 minutes remaining
```

Code that refreshes only after an API call returns 401 goes against the guide's advice.

**Can an old refresh token be sent twice?** It must not be. Zoom rotates refresh tokens on every refresh: the response includes a new one, and the one just used becomes invalid.

**Does the code treat the refresh token's lifetime as fixed?** That lifetime varies. About 90 days is common, but it is not a constant.